**Anatomy of a project tag query string**

One query for the Usage and Cost Analytics API can carry project tags in two roles. The feature is in beta under the header `analytics-usage-cost-2026-08-24`, and the usage and cost endpoints take identical forms. The query below is split across lines, and `&` joins the parts in the real URL.

```
group_by[]=tags.claude_project[region]
tags[claude_project][team][]=Data%20Platform
tags[claude_project][team][]=C%2B%2B
tags[claude_project][a%3Db][]=yes
```

**Line 1 groups.** The character after `tags` reveals the role. A dot means a group-by value, written `tags.claude_project[key]`.

**Line 2 filters.** A bracket after `tags` means a filter, written `tags[claude_project][key][]=value`. The value is `Data Platform`, and the space is URL-encoded.

**Line 3 widens the filter.** A second value on the same key is an OR, so either team qualifies. The value `C++` needs each `+` encoded, as would an `&`.

**Line 4 narrows it.** A different key is an AND. The key is `a=b`, and a `=` or `+` in a key must be encoded. Encoding is your job only in a URL that you write yourself. The SDK and the `ant` CLI handle it, so give them plain text.

The query spends three of the 20 tag values that a request can filter by in total. More than 20 returns a `400` error.

Two practical warnings apply. In cURL, add `-g` so that the brackets are sent as written. Also, the keys and values on lines 2 to 4 can appear in request logs, because they are in the URL. Grouping by `team` instead, within the limits on grouping, keeps its values out while still exposing the key.